**Q: Say Claude for Manufacturing first suggests we bid a job, and then the customer's answers come back and change the picture. What am I going to see?**

A re-scored recommendation and an explicit statement about the reversal. The plugin's `customer-inquiry-intake` skill gives a provisional bid/no-bid recommendation on an RFQ (request for quote) while questions to the customer are still open. When answers arrive that flip that recommendation, the skill tells Claude to re-score and to "say plainly that it changed and why."

The skill's reasoning is that a recommendation that silently reverses between readings is worse than either version of it. The re-scored result is still only a recommendation, which the estimator confirms or declines.